**Q: I'm new to Zoom development. What exactly is a Zoom Mail plugin, and what do I install to build one?**

A Zoom Mail plugin is an app that runs inside the Zoom Mail tab of the Zoom client. It is built with the Zoom Apps SDK, as described in the Zoom Mail reference of the partner-built Zoom plugin for Claude. That reference gives two ways to get the SDK into a project. One is installing the npm package:

```bash
npm install @zoom/appssdk
```

The other is loading it from the CDN with a script tag in the page:

```html
<script src="https://appssdk.zoom.us/sdk.js"></script>
```

Either way, the library is the Zoom Apps SDK, since no separate mail-only JavaScript SDK exists for Zoom Mail.